**Decision guide for Organization Owners: making the 10x Genomics extension available on Team and Enterprise plans**

The 10x Genomics integration for Claude is a desktop extension for single cell genomics workflows. On Team and Enterprise plans, setup is divided between two roles. The Organization Owner makes the extension available to the organization, and each user installs it from inside the Claude Desktop App.

What the Owner does depends on one setting, the Desktop Extension Allowlist, which restricts the desktop extensions that users can access. To check it, go to Admin settings > Connectors, click the "Desktop" tab at the top, and look at the "Allowlist" toggle.

**The organization uses the Allowlist.** The extension has to be added to the team:

1. Confirm that "Allowlist" is toggled on.
2. Click the "Browse" button.
3. Type "10x Genomics" in the search field.
4. Click on 10x Genomics.
5. Click "Add to your team".
6. Tell team members to download the Claude Desktop App and install the extension themselves.

**The organization does not use the Allowlist.** Confirm that "Allowlist" is toggled off. In that state every user in the organization can already reach the Desktop Extension directory, so the Owner has nothing to add, and users can go straight to installing the 10x Genomics extension.

In both cases the Owner's step concerns availability only. The installation itself is still done by each person in the Claude Desktop App.